"Native Meeting SDK Multi-Platform Delivery" is a use case in the partner-built Zoom plugin for Claude, which lives in the GitHub repository anthropics/knowledge-work-plugins. It describes a flow for delivering one embedded Zoom meeting capability on several native stacks at once: Android, iOS, macOS and Unreal. The flow aims to keep product behavior and authentication patterns consistent from one stack to the next.